**Troubleshooting: token counting returns "The block is bound to a different conversation"**

*Symptom.* You ask the Claude API to count the tokens in a conversation that contains earlier `thinking` blocks, and you receive a 400 error in place of a count:

```text
messages.1.content.0: Invalid `signature` in `thinking` block. The block is bound to a different conversation. Remove the block, or set `thinking.block_binding.prefix_mismatch_behavior` to "drop_block".
```

*Cause.* On the Claude API, token counting can fail with the same 400 that a Messages request gets. A thinking block failed the prefix check, which tests whether the content ahead of the block still matches what was there when Claude produced it. "A different conversation" refers to different preceding content. Sessions and users aren't compared.

*Getting a count.* Token counting takes the same control that Messages takes. Send the beta header `anthropic-beta: thinking-binding-controls-2026-08-01` and include this in the counting request:

```json
{
  "thinking": {
    "type": "adaptive",
    "block_binding": {
      "prefix_mismatch_behavior": "drop_block"
    }
  }
}
```

*Reading the result.* Any thinking block that gets dropped is excluded from the number that comes back, so the count doesn't cover everything you sent. The counting response also has no `input_transformations`, the array in which a Messages response sent with the beta header lists each dropped block by `type`, `path` and `reason`. You get a total without a list of what was removed.

*Finding the change.* To see which blocks are affected, send the conversation as a Messages request with the same header and `"drop_block"`, then look for entries whose reason is `prefix_binding_mismatch`. Those point to a change in your own code's handling of the history, and the lasting fix is to make that code append-only.